**After updating Claude Code, our proxy answers 401. We use `ANTHROPIC_AUTH_TOKEN` with a custom `ANTHROPIC_BASE_URL`. What changed?**

Look at the `x-api-key` header. Claude Code 2.1.353 changed how it is set on requests that combine `ANTHROPIC_AUTH_TOKEN` with a custom `ANTHROPIC_BASE_URL`. On those requests, only three things set `x-api-key`:

- the `ANTHROPIC_API_KEY` variable
- `apiKeyHelper`
- a custom header

If you have none of these configured, nothing sets `x-api-key` on those requests. The Claude Code changelog's advice for a proxy that answers 401 is to set one of the three.